In Claude Managed Agents, the word "environment" names a reusable configuration template. Containers in Anthropic's infrastructure are spun up from that template, and it carries settings such as the network policy. An environment is a separate object from a session and can be used again and again. The link between the two is mandatory, because the request that creates a session has to include an `environment_id` identifying the environment to use.